# Choosing a key for reading plugin marketplaces

Claude Enterprise organizations can read a plugin marketplace through the Get Plugin Marketplace endpoint of the Claude Plugins API, `GET /v1/organizations/plugin_marketplaces/{marketplace_id}`. The API is closed to Claude Platform (Claude Console) organizations and to organizations with HIPAA readiness enabled. Which key to use depends on whose marketplace you need.

**You need a marketplace in the key's own organization.** Any accepted credential works. The options are an Admin API key scoped `read:plugins` or `read:org_audit`, and a Compliance Access Key scoped `read:compliance_org_data`. The compliance scope is accepted only for as long as the Compliance API is enabled.

**You need a marketplace in a child organization.** Pick a key that meets two tests: its scope is `read:org_audit` or `read:compliance_org_data`, and it was created for all of a parent organization's linked organizations. Such a key can pass the `organization_id` query parameter, holding the child's UUID or `org_`-prefixed ID, to read that child in place of the organization where the key was created.

**You hold a `read:plugins` key and want another organization.** That key will not do. Keys that fail the two tests above can put only their own organization's ID in `organization_id`, and any other organization comes back as a 404.

**You want more throughput.** Adding keys in the same organization does not raise the limit. The allowance is 300 requests per minute for the organization the key was created in, or for the parent organization when the key has none of its own. All Plugins API `GET` and validation requests draw on that allowance.